**Standardizing on the Opus family across clouds. Do the three versions have equal platform coverage for classifier refusals?**

Two of them do. Claude Opus 5.5 and Claude Opus 5 are listed for Messages API classifier refusals on every platform: the Claude API, Amazon Bedrock, Amazon Bedrock (bedrock-runtime), Claude Platform on AWS, both Claude Models on Google Cloud options and both Microsoft Foundry options.

Claude Opus 5.6 is absent from two lists, Amazon Bedrock and Microsoft Foundry (hosted on Azure). Read those names closely, since the similarly named Amazon Bedrock (bedrock-runtime) and Microsoft Foundry (hosted on Anthropic) both include it. A classifier refusal is the response you get when a safety check declines the request, with `stop_reason` set to `refusal`.